"Open questions for owners" is a list in the support-desk as-tool plan (2026-10-09) of Anthropic's single-agent-loop-kit. Among its items, it asks which behaviour is wanted where `router.md:17` and `router.md:18` contradict each other, and whether `create_return` should refuse an ineligible order itself so that `returns.md:15` stops being the only guard. It also asks whether `get_account` and `update_shipping_address` can return a masked address, who owns the router prompt, and whether the two-day trace window (2026-09-01 to 2026-09-02) is typical traffic.